**Aren't domain entries in a Claude Tag Bundle just a denylist? I can't see another use for them.**

Blocking is one of three uses. Every domain entry names one or more hosts and carries an action, either `allow` or `block`, and together a Bundle's entries control which services Claude can reach. Use them to:

- open a service that needs no credential, for example a status API, with `allow`
- stop Claude's requests to a host with `block`
- audit which hosts the Bundle allows or blocks by reading its entries

A service that needs a key or password calls for a credential instead. The Claude Tag API that manages these entries is in beta and limited to Claude Enterprise organizations.